**Q: How do we keep AI results visible as the rollout grows? Is there a reporting rhythm Anthropic recommends?**

A: Anthropic's Enterprise AI Transformation Guide recommends regular "wins reporting," which maintains visibility as an organization scales. For leadership, it calls for monthly executive updates that highlight breakthrough applications, adoption metrics trending in the right direction, and ROI (return on investment) calculations that justify continued investment. For employees, it suggests internal channels such as Slack channels, newsletters and all-hands segments, where people see their peers achieving results. The guide's reasoning is that "Social proof drives adoption faster than top-down mandates."